**Replacing a JSON lookup with a live search**

A knowledge-base tool that should query a live service no longer needs to load `knowledge_base.json` with `_load(...)` or compare titles locally. It makes an authenticated GET request, decodes the reply with `resp.json()`, formats it and returns text via `_text_result`, a workshop helper. Substitute your own endpoint for the example address. In the Python code of the Claude Agent SDK workshop (`anthropics/agent-sdk-workshop`), that request goes through `httpx.AsyncClient`:

```python
import httpx

@tool(
    "search_knowledge_base",
    "Search the internal knowledge base for articles matching a query.",
    {"query": str},
)
async def search_knowledge_base(args: dict) -> dict:
    query = args.get("query", "")
    async with httpx.AsyncClient() as client:
        resp = await client.get(
            "https://your-kb.example.com/api/search",
            params={"q": query},
            headers={"Authorization": f"Bearer {os.environ['KB_API_KEY']}"},
        )
        results = resp.json()
    return _text_result(format_results(results))
```